stdio and SSE are two MCP (Model Context Protocol) server types for Claude Code plugins, and the plugin-dev toolkit says when to pick each. stdio, which runs a local child process, suits local tools or custom servers, the lowest latency, work with file systems or local databases, and distributing the server with the plugin. SSE (Server-Sent Events) suits hosted services, OAuth authentication, official MCP servers (Asana, GitHub) and automatic reconnection.